"No obvious blocking patents" tells the reader that a triage turned nothing up; it does not establish that a product is clear. A formal freedom-to-operate opinion is different: a comprehensive search, full claim construction and element-by-element infringement analysis of each claim of each relevant patent, delivered as a professional legal judgment, usually by registered patent counsel. This distinction is drawn by fto-triage, the patent triage skill in the ip-legal plugin of Anthropic's claude-for-legal repository, about its own results.